**Is there an Admin API call that shows every MCP tunnel in my organization?**

Yes. The List Tunnels endpoint of the Anthropic Admin API, `GET /v1/organizations/tunnels`, lists the MCP tunnels that belong to the caller's organization. Before you build on it, know that the endpoint is deprecated. It has been superseded by `/v1/tunnels` on the Claude API, and it will be removed after a migration window. Code that already calls `GET /v1/organizations/tunnels` keeps working during that window when it sends the `anthropic-beta: mcp-tunnels-2026-05-19` header and uses the `org:manage_tunnels` scope. If you are writing something new, go to `/v1/tunnels` instead of the Admin API path.